**Sending one of Claude Code's request bodies uncompressed**

When Claude Code compresses the body of one of its own requests, it does so after a mod's `http.fetch` hook has run, so the hook finds uncompressed content in `e.init.body`. To stop that compression, pass the event on with the flag cleared:

```js
next({ ...e, init: { ...e.init, compress: undefined } })
```

This needs Claude Code v2.1.321 or later, and with the built-in guard loaded the mod must count as the organization's to see the event. The flag that signals pending compression is `e.init.compress`.